**Q: I thought Claude Code pulled in every plugin dependency automatically. One of mine uses a `command` source and never shows up for my users. Bug?**

That's intended behavior. Claude Code has two limits on installing dependencies for a plugin:

- It never installs a dependency with a `command` source itself.
- It never runs a dependency's `headersHelper`, a setting that a plugin's marketplace entry can include.

In either case, your users have to install the dependency themselves before they install your plugin. Retrying through another route won't get around this, because the same limits apply to the other operations that install missing dependencies, including `/reload-plugins`, marketplace auto-update, and re-running `claude plugin install`.